**Turning several ranks into one relevance score**

To reduce a document's positions in multiple search rankings to a single number, add a constant `k` to its rank in each ranking, take the reciprocal of each result and sum those reciprocals. Higher totals mark more relevant text chunks. With `rank_i(d)` standing for the rank of document `d` in the i-th ranking, the calculation is `RRF_score(d) = Σ(1 / (k + rank_i(d)))`. The Building with the Claude API course on Claude Academy uses this formula to merge search results, and its name is reciprocal rank fusion (RRF).